**Why a waiting request shouldn't slow down a neighboring call**

The calls in one Claude Messages API response are answered together in one message. If an async tool loop held a `wait` call, leaving it open until background work finished, any other call from that response would have its first result held up as well. For instance, `run_tests` for the `web` package next to `wait` would not get its running result promptly. So the loop answers every call of such a mixed response right away, `wait` included. Anthropic's Python tutorial gets this effect by keeping the variable `limit` at 0, which makes `take_finished(limit)` collect finished results without pausing.